Interrupted Claude Code sessions are a risk when a self-hosted Agent Proxy is unavailable for too long: once the outage outlasts a runner's lease, the runner can exit and interrupt its sessions. This matters for routine configuration work, since a new setting value takes effect through a restart. The procedure for any Agent Proxy setting, such as `SELF_HOSTED_AGENT_PROXY_LOG_LEVEL`, is to edit the environment variable and restart the proxy.